Built-in mods are the mods that ship as part of Claude Code, such as `AGENTS.md` support, as opposed to mods in plugins that a user or an organization installs. A mod is a plugin that runs code inside Claude Code. Built-in mods aren't affected by `allowManagedModsOnly`, `allowManagedHooksOnly`, `disableAllHooks`, or `disableSideloadFlags`. Each built-in mod has its own switch instead.